**Can one subagent be given its own spending limit?**

No. Claude Managed Agents (beta) offers no way to cap a single thread, which is the separate conversation each agent runs in during a multiagent session. Take a coordinator with three research workers: whatever any of the four consumes is added to one running total and measured against one limit. Each contribution to that total uses the prices of the model serving that particular thread, not the coordinator's model. The single limit covering all threads is the session budget.